**Why an empty reply still counts tokens**

An empty string response from the Claude Messages API still shows a non-zero `output_tokens` count. The cause is the processing on both sides of the model: requests are converted into a model-suitable format, and generated output passes through a parsing stage before it becomes the API response. Reported token counts therefore differ from the exact text a developer can see. These counts are what Anthropic's API uses for billing and rate limits, and they appear in the response's `usage` object.